A computer science student wants to add a tinted look to his camera for a class project built on the Zoom Video SDK for Web. He knows how to draw on a canvas but is unsure how to connect that drawing code to outgoing video, or in what order to build the pieces.

The Zoom plugin's Video SDK Web reference points to `VideoProcessor`, the class that intercepts and modifies frames before transmission, and gives four steps:

1. Create a video processor worker. The examples use a file named `video-processor-worker.js`.
2. Extend the `VideoProcessor` class.
3. Implement `processFrame()` to modify each frame.
4. Output to an `OffscreenCanvas`.

His tint belongs in step 3. In the reference's examples, `processFrame(input, output)` receives the frame as `input` and draws on `output` through `output.getContext('2d')`.